Each month a landscaping-estimate company splits its Claude bill among three products by guessing percentages. Two products have their own workspaces, the divisions of a Claude Platform organization, and the oldest product still runs in the default workspace that every organization has.

The Usage and Cost Analytics API replaces the guess, since it tracks usage and costs by workspace. The oldest product needs no special handling: usage and costs in the default workspace are reported under the default workspace's own ID, a `wrkspc_` value like any other, and that ID works for filtering and grouping.

To learn the ID, read the `anthropic-workspace-id` header on a Claude API response to a request that resolved to the default workspace. One trap applies to older reports: the legacy Usage and Cost API shows `null` for the default workspace's `workspace_id`.